**Can I put speed numbers in a claude-tag-plugins SKILL.md?**

Only with a citation. The contributing guidelines for anthropics/claude-tag-plugins say that `SKILL.md`, the per-plugin file containing the connection guide and core operations, must not include specific performance numbers or benchmark claims unless they are cited. The same guidelines ask authors to keep the prose in `SKILL.md` qualitative and let the API reference docs carry the detail. An uncited figure for how fast an endpoint responds would therefore have to come out, and fine-grained API detail belongs in the plugin's `references/` directory.